**The optional `tab_id` field**

`tab_id` is an optional input field on browser toolset actions such as `scroll`, `scroll_to` and `get_page_text` in the Claude platform's beta Messages API. It names the tab to act on. When the field is omitted, the action applies to the active tab. This `scroll_to` input names its tab, with a placeholder as the identifier:

```json
{"target": {"type": "ref", "ref": "ref_7"}, "tab_id": "<tab id>"}
```